Including both `remotes` and `packages` in an MCP Registry `server.json` allows Model Context Protocol (MCP) host applications to choose their preferred method of installation. The `remotes` property supplies a remote URL, and the `packages` property supplies a non-remote option such as an npm package that uses the `stdio` transport. With the two present in one file, the decision between them is left to the host application. The MCP Registry is in preview, and breaking changes or data resets may occur.